Claude Code Setup is a plugin listed in the Claude marketplace on claude.com. It analyzes a codebase and recommends Claude Code automations tailored to that project. To decide what to suggest, the plugin examines three things: the project's structure, its dependencies and its patterns. From these it proposes the integrations that it judges most valuable, such as hooks, skills, MCP servers and subagents.